**From AWS environment variables to a signed cURL request for Claude**

Three environment variables, `AWS_ACCESS_KEY_ID`, `AWS_SECRET_ACCESS_KEY` and `AWS_SESSION_TOKEN`, provide the credentials cURL needs for Claude on Amazon Bedrock's `bedrock-runtime` endpoint. Check your cURL version when the model ID includes a colon, as `global.anthropic.claude-haiku-4-5-20251001-v1:0` (Claude Haiku 4.5) does, because correct signing of that path needs version 8.9.0 or newer. The first two variables go to `-u`, the token goes into a header, and `--aws-sigv4` requests the signature. For `us-west-2`, add these options to the command:

```bash
  --aws-sigv4 "aws:amz:us-west-2:bedrock" \
  -u "$AWS_ACCESS_KEY_ID:$AWS_SECRET_ACCESS_KEY" \
  -H "x-amz-security-token: $AWS_SESSION_TOKEN" \
```